A Claude Code plugin packages skills, hooks and MCP configurations into one installable bundle. Anthropic's May 14, 2026 article on large codebases presents plugins as the answer to good setups staying tribal, known only to a few people. A new engineer who installs the plugin on day one immediately has the same context and capabilities as colleagues already using Claude. Updates to a plugin can be distributed across the organization through managed marketplaces.